One recruiter on a hiring manager's team screens specialist candidates far better than anyone else, and nobody can point to a document that explains how she does it. The manager wonders whether such work is a sensible place to try AI.

Anthropic's Claude Cowork deployment guide calls this kind of work "expertise-dependent but process-driven" and says that, among its categories of pilot candidates, this one pays back the most. Its examples are business reviews, specialized recruiting screens and product briefs.

The guide's reasoning is that only the best people do such work well today because they have internalized a process nobody wrote down. Once that process is encoded in a skill, which makes a workflow repeatable in Claude Cowork, everyone on the team inherits it. For this manager, the step is to capture the recruiter's screening process in a skill that her colleagues can run.